**Shouldn't Claude read all of the initiating-coverage reference files up front, so it has the whole workflow in view?**

The skill says the opposite. Anthropic's initiating-coverage skill, the equity research workflow in the financial-services GitHub repository, stores detailed instructions for its five tasks in separate reference files, and it tells Claude to load only the file associated with the specific task being performed. The stated reason is size: "These files are very large - do not load multiple reference files at once." Timing is specified as well, since the appropriate file is to be read at the start of the task. A request for Task 2 (financial modeling), for instance, means reading `references/task2-financial-modeling.md` and leaving the files for the other tasks unloaded.